# How to set a default effort level in Claude Code

Effort level controls how deeply a model reasons in Claude Code. Lower levels finish straightforward tasks faster and at less cost, while higher levels think harder about complex problems. The `effortLevel` setting supplies the default for any model that has no level saved for it. The key is unset by default and can go in any settings file.

**1. Choose a value.**

- `"low"` gives the least reasoning and suits short, scoped tasks where latency matters and intelligence isn't the deciding factor.
- `"medium"` cuts token usage for cost-sensitive work that can give up some intelligence.
- `"high"` balances token usage against intelligence.
- `"xhigh"` reasons more deeply and spends more tokens.

**2. Choose a file.** For a default that covers every model, use project settings (`.claude/settings.json`), local settings (`.claude/settings.local.json`), managed settings, or the settings you pass with `--settings`. The user file, `~/.claude/settings.json`, won't do this job, because Claude Code ignores `effortLevel` there for Opus 5.5, Sonnet 5.5, Haiku 5.5, Fable 5.2 and newer models.

**3. Add the key.**

```json
{
  "effortLevel": "xhigh"
}
```

**4. Override it when needed.** The `--effort` flag beats the setting for a single session. The `CLAUDE_CODE_EFFORT_LEVEL` environment variable outranks both the flag and the setting, so check whether it is set when a session runs at a level you didn't choose.